**Exercise: profile a trip-planning agent on the Claude API from its code**

**Setup.** A web application plans trips with the Claude API. A traveler types a request and looks at a spinner until the full itinerary appears. The application uses an agent loop: it calls the model, runs the tools the model asks for, and calls again until the plan is done. You have the repository and may not make billed calls.

**Questions.**
1. Why read the code at all?
2. What do you record while reading?
3. Which change does the spinner suggest?
4. How long should your list of changes be?

**Answers.**

1. Certain structural facts that drive latency never show up in logs. The request-building code and the agent loop are the only places that reveal, for example, what each call sends and whether it is cached. Reading them is unbilled.

2. Besides request content and caching, note the number of model calls per trip plan, the work done in the gaps between calls, everything the model writes with thinking included, and what the traveler sees during the wait.

3. Streaming, which shows the response as it arrives. Both conditions for proposing it are met: the code does not stream, and a person is watching. The proposal should state that it reduces the wait the traveler feels more than it reduces total time.

4. Short. Most latency levers, meaning changes that could cut the wait, will not earn a place here, so each entry is matched to where this agent waits and carries a reason. If slow read-only lookups run between calls and are independent, running them concurrently fits; booking tools with side effects or a required order are the case to watch out for.